**How to build a spreadsheet that prices a Claude Managed Agents session**

Seven input cells and one formula are enough to estimate a session at Anthropic's published USD rates. The sample values describe a one-hour coding session on Claude Opus 5.6.

| Cell | Meaning | Sample |
| --- | --- | --- |
| B1 | Uncached input tokens | 50,000 |
| B2 | Cache read tokens (input served by prompt caching) | 0 |
| B3 | Output tokens | 15,000 |
| B4 | Input rate per million tokens | 4 |
| B5 | Output rate per million tokens | 20 |
| B6 | Cache read multiplier | 0.05 |
| B7 | Hours in `running` status | 1.0 |

```
=(B1*B4 + B2*B4*B6 + B3*B5)/1000000 + B7*0.08
```

1. Enter the samples. The result should be 0.58, made of $0.20 for input, $0.30 for output, and $0.08 for runtime.
2. Test caching by setting B1 to 10,000 and B2 to 40,000. The cache reads cost $0.008, and the total falls to 0.428.
3. Update B4, B5, and B6 together whenever the model changes. The 0.05 multiplier is the Claude Opus 5.6 value and does not hold for every model.
4. Allow fractions in B7, since runtime at $0.08 per session-hour is metered to the millisecond. Add no row for code execution container hours, because session runtime takes their place.
5. Check two agent settings. If `model.inference_geo` is pinned to `"us"`, multiply the token portion by 1.1, the same factor as US-only inference on the Messages API. That turns the step 1 tokens from $0.50 into $0.55, for a total of $0.63. If `model.speed` is `"fast"`, fast mode premium pricing applies, so the standard rates in B4 and B5 understate the cost.